The install command fails inside a locked-down container, and so does signing in. A DevOps contractor is tempted to fix both by opening `claude.ai` for every container in which sessions run. He is setting up a Claude Code self-hosted environment, which runs cloud sessions on runners inside the client's network and is in public beta on Team and Enterprise plans.

Runner and session traffic doesn't need `claude.ai`. Two host-side flows do reach it. The one-line installer fetches `install.sh` from `claude.ai` at install time. Interactive `claude auth login` signs in through it, and the guided setup, `doctor`'s signed-in mode and CI dispatch all use that login.

He should run those flows from a host whose egress allows `claude.ai` rather than widening session-container egress, which stays limited to the hosts that sessions need.